# Decision guide: Remote Control or a cloud session for a long Claude Code task

Claude Code has two ways to keep a long task moving after you leave your desk. Remote Control keeps the session on your own machine and lets you steer it from a phone or browser. A cloud session runs in a cloud VM that starts from a fresh clone of your repository.

| Your situation | Choice |
|---|---|
| The work is already under way in a terminal on your machine | Remote Control |
| The task needs something only your machine has | Remote Control |
| Your GitHub repository holds everything the task needs, and your computer can't stay on | Cloud session |
| You want several tasks running at once | Cloud session |
| The task is on a repository you haven't cloned | Cloud session |

Both Remote Control rows carry a condition: the computer has to stay on, and the `claude` process has to keep running. To continue work in progress this way, run `/remote-control` in that session. An existing session can't be pushed to the cloud from the terminal.

Some tasks need something local on a computer that must shut down, and neither option fits those yet. When the local item is code or configuration, push it to the repository and use a cloud session. When it is a database on your laptop or an interactive sign-in, find a way to leave the computer on.

**Availability.** Remote Control works on Pro, Max, Ultra, Team, and Enterprise plans and doesn't support API keys. On Team and Enterprise, an Owner must first enable the Remote Control toggle in Claude Code admin settings. Cloud sessions are open to Pro, Max, Ultra, and Team plans, and to Enterprise users with premium seats or Chat + Claude Code seats.